Sentiment maintenance and customer satisfaction score (CSAT) are the business-impact metrics that reflect how customers feel about a Claude support chatbot. For sentiment maintenance, sentiment analysis tools measure sentiment at the beginning and at the end of each conversation, and the aim is maintained or improved sentiment in 90 percent of interactions. CSAT measures satisfaction with the chatbot interaction, usually through post-interaction surveys, and the aim is a score of 4 out of 5 or higher.